To turn on GitHub auto-flagging and auto-releasing from Claude, or to find out why a particular pull request wasn't classified, a user of the LaunchDarkly plugin relies on a single skill. The plugin's listing in the Claude plugin marketplace gives both of those jobs to the skill named Release Autopilot, one of the plugin's CodeControl capabilities.